`usage.server_tool_use` is where a Claude API response records code execution tool activity, under the key `code_execution_requests`. It sits next to the token counts in the `usage` object:

```json
{
  "usage": {
    "input_tokens": 105,
    "output_tokens": 239,
    "server_tool_use": {
      "code_execution_requests": 1
    }
  }
}
```

In this response, the request used 105 input tokens and 239 output tokens, and the code execution count is 1.